Priya maintains a small web application by herself and worries that her code has security holes she lacks the training to spot. She already works with Claude and wonders whether something made for this job can be added to it.

The Claude marketplace lists a plugin that fits: Black Duck Security Scanner. Its listing sums it up as "AI-powered security vulnerability scanning via Black Duck Signal." Signal is the Black Duck analysis that does the scanning, and the plugin is how she reaches it. To install it, Priya opens the plugin's page at https://claude.com/marketplace/plugins/black-duck-security-scanner and selects "Add to Claude". Before scanning, she should know that the source content she scans is transmitted to Black Duck's remote analysis endpoint for processing.